`anthropic-user-profile-id` is the header that carries a user profile's ID from Claude for Foundation Models, the beta Swift package for the OS 27 betas. When the model is created with `userProfileID:`, the package sends this header on every request, along with the `user-profiles-2026-08-18` beta. The API checks the ID, so an unknown ID fails the request. With `.proxied` authentication, where requests pass through your own backend relay, the relay has to forward both headers. Here `auth` is the credential and `profileID` the profile's ID:

```swift
ClaudeLanguageModel(name: .opus5_5, auth: auth, userProfileID: profileID)
```